**Code review: a Claude Code setup script for Amazon Bedrock**

The script under review prepares a shell for running Claude Code on Amazon Bedrock:

```bash
export CLAUDE_CODE_USE_BEDROCK=1
export DISABLE_ERROR_REPORTING=1
export DISABLE_FEEDBACK_COMMAND=1
# Surveys are off on Bedrock, nothing to set
```

**Line 1: keep.** Claude Code leaves metrics, error reports and `/feedback` bug reports off by default on Amazon Bedrock, and that behavior requires `CLAUDE_CODE_USE_BEDROCK` to be 1. If the script is adapted for another provider, swap in the matching variable: `CLAUDE_CODE_USE_VERTEX` for Google Cloud's Agent Platform, `CLAUDE_CODE_USE_FOUNDRY` for Microsoft Foundry, or `CLAUDE_CODE_USE_ANTHROPIC_AWS` for Claude Platform on AWS. Those three providers share Bedrock's defaults.

**Lines 2 and 3: these repeat a default.** Error reports and `/feedback` reports to Anthropic are already off by default on Bedrock once line 1 is in place.

**Line 4: incorrect.** Session quality surveys, the prompts asking "How is Claude doing this session?", are an exception and run by default on every provider. To hide them, replace the comment with:

```bash
export CLAUDE_CODE_DISABLE_FEEDBACK_SURVEY=1
```

**Missing consideration.** The other exception is the WebFetch domain safety check, in which the WebFetch tool sends a hostname to `api.anthropic.com` before fetching. Using Bedrock does not remove it. On a network that blocks `api.anthropic.com`, WebFetch requests fail until the domain is allowlisted or `skipWebFetchPreflight: true` is set in settings, which makes WebFetch skip Anthropic's blocklist.

**Suggestion.** A shell script is not the only home for these values. All of these environment variables can be checked into `settings.json`.